Reading the environment key is what disqualifies some sample code in production on a self-hosted Claude Managed Agents server: that key is accepted for every session in the environment, so a session's container doesn't get it. The samples affected are those in "Run the SDK worker inside the sandbox," and they don't work there as they are. This is one of two extra points for SDK workers. The other is to use the latest SDK version, because a worker on an earlier one runs each tool call on arrival.